The `onPress` callback of a button in a Claude Code mod can increment a counter that local sessions share through `$.store`. In this JavaScript, `count` is an atom (a named `$.state` value with a default) and `update`, imported from `claude-code`, writes it:

```javascript
onPress: async () => {
  const saved = Number((await $.store.get('count')) ?? 0)
  await $.store.set('count', saved + 1)
  await update($, count, () => saved + 1)
}
```

It re-reads the store, saves the new number, then writes `$.state`, which redraws any `ui.render` hook that read `count`. A write from another session between the `get` and `set` is still lost.